**Will our prompts teach future models?**

Marco runs a small studio that writes dialogue for video games. His team drafts character lines with a tool built on the Anthropic API, and over lunch a writer wonders aloud whether all those goblin speeches end up shaping what later models learn. Marco does not know the answer and promises to check.

Anthropic does not use data sent via the Anthropic API for training. One exception applies: a customer may have an agreement with Anthropic that states otherwise. Marco's check therefore comes down to a single question, which is whether his studio has such an agreement. If it has none, the prompts are not used for training. This is a separate matter from deletion: for paid API customers, Anthropic does not support ad hoc deletion, meaning one-off removal of sent data on request.